Olga is on call for her company's developer platform when a data engineer reports that a reference repository never appeared in his session. All he can see is a step marked `Skipped` that mentions the checkout hook, and Olga needs the actual error.

Their sessions run in a Claude Code self-hosted environment, a public beta on Team and Enterprise plans in which a runner process on the company's infrastructure executes cloud sessions. The `checkout` lifecycle hook is the script that replaces the runner's built-in clone and fetch. When it fails for a repository the session only reads from, the runner skips that repository and posts the `Skipped` step.

When that step mentions the checkout hook, the failure detail is in the runner's log, on the `[runner:warn] checkout hook failed` line. Olga searches the log of the runner that handled the session for that text.